**Full tool access that still pauses at every call**

A newly connected Model Context Protocol (MCP) server shows two behaviors together in Claude Managed Agents (beta). None of its tools is hidden from the agent, and no call to one proceeds until the user approves it. Both come from leaving the server's `mcp_toolset` entry in the `tools` array unconfigured. With `default_config` and `configs` absent, all exposed tools are enabled, and the permission policy in force is the default, `always_ask`. The approval behavior should not be assumed on Amazon Bedrock, where the default policy is a different one.